For a personal prototype, Anthropic's `build-mcp-server` skill (in the `mcp-server-dev` plugin) lets speed decide how tools are carved up: its decision matrix accepts whichever tool pattern is fastest. The deployment that it pairs with this scenario is local stdio, an MCP (Model Context Protocol) server launched as a script via `npx` or `uvx`. The skill treats that form as a stepping stone that is painful to distribute, and notes an upgrade path to MCPB, a local server packaged with its runtime.